**Retiring a custom tool in an async tools conversation**

To make Claude stop calling a custom tool while using async tools in the Claude Messages API, choose the method by model. Where the model lacks mid-conversation tool changes (a beta feature), reply to each additional call with a `failed` result stating that the tool is no longer available. Where the model has them, leave the definition in place and withdraw the tool through a `tool_removal` block.